**Left arrow and startup warnings in Claude Code 2.1.203**

The left arrow stopped closing the background tasks, diff and workflow detail views in Claude Code 2.1.203 (July 7, 2026); pressing Esc closes them instead. The "claude command missing or broken" warnings also changed in that release. They were removed from startup and began appearing in `/doctor` and `/status`.